A junior UX writer at a language-learning company has written every message in the same cheerful voice, including the one that appears when a lesson fails to load. Her manager says it feels wrong there, and she wants to know how the voice should shift.

The ux-copy skill in Anthropic's Design plugin adapts tone to context and names four cases:

- **Success**: celebratory but not over the top
- **Error**: empathetic and helpful
- **Warning**: clear and actionable
- **Neutral**: informative and concise

The failed lesson is an error, so it calls for empathy and help instead of cheer. A finished course is a success and can be celebrated in moderation. A notice that unsaved answers will be lost is a warning, which should be clear and give the learner something to do. A plain status line stays informative and concise.